**Dividing up the hosting in Claude Managed Agents**

An agent in Claude Managed Agents acts through tools. The agent toolset supplies eight of them, built in: bash, read, write, edit, glob, grep, web fetch and web search. The agent uses them in its sandbox, and the platform offers three arrangements that differ in how much you operate yourself.

| Arrangement | What you host |
| :-- | :-- |
| Cloud sandboxes | No sandbox. Tools and code run in isolated Linux containers on Anthropic-managed infrastructure. |
| Self-hosted sandboxes | The sandboxes that execute the agent's tool calls. Claude continues to run on Anthropic's side. |
| Self-hosted Claude Managed Agents | The whole service: the API, the agent loop, the storage and the sandboxes. |

The middle row needs a component on your side, called a worker, that picks up work. You do not have to write it from nothing. Prebuilt self-hosted workers come with the `ant` CLI and with the Python, TypeScript and Go SDKs. Such a worker claims sessions from a self-hosted environment and runs their tool calls. The worker also looks after memory stores, the collections of text documents that carry information from one session to another: it downloads a store into the self-hosted sandbox and syncs it back to the store.

A separate feature concerns timing. With async tools in Claude Managed Agents, a running tool call does not stop the agent, which can continue its work and respond to your messages in the meantime.

When reading the table, note how far apart the last two rows are. A self-hosted sandbox relocates tool execution only, while Self-hosted Claude Managed Agents puts all four parts of the service on your infrastructure.